# Allow and deny results in the Claude Agent SDK

An application built on the Claude Agent SDK receives approval requests through a callback passed in the query options, named `canUseTool` in TypeScript and `can_use_tool` in Python. The callback fires when Claude wants to use a tool that nothing earlier in the permission flow has approved. In some configurations, such as `dontAsk` mode, Claude Code doesn't call it.

Every answer that the callback gives has one of two types:

| Response | Python | TypeScript |
| - | - | - |
| Allow | `PermissionResultAllow(updated_input=...)` | `{ behavior: "allow", updatedInput }` |
| Deny | `PermissionResultDeny(message=...)` | `{ behavior: "deny", message }` |

An allow result lets the tool run. The parameters are the ones Claude asked for, unless the callback supplies a modified input in `updatedInput` (TypeScript) or `updated_input` (Python). The plainest approval hands the received input back untouched, so the tool executes exactly as Claude requested.

A deny result blocks the tool. It carries a message explaining why, which Claude sees, and Claude may then try a different approach.

Both examples below use a placeholder, `ask_user` or `askUser`, for the application's own prompt UI.

```python
from claude_agent_sdk.types import PermissionResultAllow, PermissionResultDeny


async def can_use_tool(tool_name, input_data, context):
    approved = await ask_user(f"Allow {tool_name}?")

    if not approved:
        return PermissionResultDeny(message="User rejected this action")
    return PermissionResultAllow(updated_input=input_data)
```

```typescript
canUseTool: async (toolName, input) => {
  const approved = await askUser(`Allow ${toolName}?`);

  if (!approved) {
    return { behavior: "deny", message: "User rejected this action" };
  }
  return { behavior: "allow", updatedInput: input };
};
```